**Q: I compared logs for a Claude Code auto mode request, and our gateway isn't deleting anything. The upstream's own response simply has no `safeguard_results` field. Now what?**

Then look at where the gateway sends the request. `safeguard_results` is the response field that auto mode's server-side checks return. When the upstream doesn't include it, confirm that the gateway route ends at a Claude model and that the request is in a format the upstream accepts. If the routing is right, there is a second explanation to consider: the server-side checks might not have reached that platform yet.